Sales reps ask questions about pitch decks in a presentation coaching tool, which sends the text of each slide to Claude as a separate block and wants to light up the matching thumbnails. The developer goes looking for page numbers in the reply and finds none.

That is expected with the Claude API citations feature. A custom content document, meaning one built from developer-supplied blocks, is cited by block position instead of by character or page:

```json
{
  "type": "content_block_location",
  "cited_text": "The exact text being cited",
  "document_index": 0,
  "document_title": "Document Title",
  "start_block_index": 0,
  "end_block_index": 1
}
```

Counting starts at zero and the end is exclusive, so 0 to 1 covers only the first slide. In Python, `slides[start_block_index:end_block_index]` selects the right thumbnails. The tool can also display `cited_text` under the thumbnail; that field does not count toward output tokens.